**A Claude Code plugin loads, yet one of its hooks or MCP servers is broken**

A plugin that loads is not proof that its npm or Bun packages are in place. If most of a plugin works in Claude Code while the pieces that import Node.js packages don't, those packages may be missing from the cached copy. The step responsible is the automatic dependency install that Claude Code runs when it creates a plugin's cached version directory. Claude Code loads the plugin even after that install has failed or been skipped, so the damage is limited to the parts that depend on the absent packages.